A restaurant booking bot moves through stages: browsing, reserving, then confirming. Its developer keeps a separate tool list per stage and swaps lists in each Messages API request, which invalidates the prompt cache for the whole conversation at every swap.

Mid-conversation tool changes replace the swapping. The developer declares the full tool set in `tools` on the first request and never edits that array. A `tool_addition` block then offers a tool, and a `tool_removal` block withdraws one. After the reservation is made, this message withdraws a declared tool named `reserve_table`:

```json
{
  "role": "system",
  "content": [
    {"type": "tool_removal", "tool": {"type": "tool_reference", "name": "reserve_table"}}
  ]
}
```

The feature is in beta on models that support mid-conversation system messages, such as claude-sonnet-5-6. Requests send `inline-tools-2026-09-15` or `mid-conversation-tool-changes-2026-07-01` as a beta header, preferring the first where the platform accepts both.